After a week of sync failures, a retailer's operations director has gone over the support queue's head and demanded to know who is responsible. Mei, the customer success lead, has to write back today and is tempted to explain that another team caused the trouble.

Anthropic's customer-support plugin advises against that in its `/draft-response` skill. Its approach to handling an escalation starts by acknowledging the severity and the customer's frustration. The reply then takes ownership, with no deflecting or excuse-making, and provides a clear action plan with a timeline. It identifies the person accountable for resolution, and it offers a meeting or call if that is appropriate for the severity.

Claude's draft comes with internal notes that include an "Escalation note", used if someone else should review the message first.